**The Ahrefs Plugin for Claude: An Overview**

Ahrefs appears in the Claude marketplace on claude.com as a plugin, under the short description "SEO & AI search analytics". SEO stands for search engine optimization, and the second half of the description points to the plugin's other area: how brands appear on AI platforms. The listing offers an "Add to Claude" link.

Four broad activities define the plugin's scope. From within Claude, a user can research keywords, analyze backlinks (links that point to a site from other sites), track rankings and monitor brand visibility. The listing places this work across both traditional search and AI platforms.

A second set of uses is more specific. According to the marketplace listing, the Ahrefs plugin can be used to:

- discover keyword opportunities
- compare competitor performance
- audit link profiles
- measure share of voice in LLM responses

An LLM is a large language model, so the last item concerns how much of the presence in model-generated answers belongs to a given brand. A link profile is the overall set of links pointing to a site.

The listing also describes how Claude works with the plugin. It says that Claude combines multiple Ahrefs analyses in a single conversation, and it names three parts of that work: "asking clarifying questions, cross-referencing data points, and turning complex SEO metrics into actionable insights." By that account, a user is not limited to one analysis per conversation, and several kinds of Ahrefs analysis can be brought together in the same exchange with Claude.